A wedding videographer converts her footage with an unmodified copy of FFmpeg 7.0.2. She worries that the tool's license might attach to the finished films, or that her right to use it could be withdrawn.

The anthropics/skills repository lists FFmpeg 7.0.2 under the GNU General Public License v3.0 in `THIRD_PARTY_NOTICES.md`, and section 2 of that license, Basic Permissions, addresses both worries. Its rights are granted for the term of copyright on the Program and are irrevocable provided the stated conditions are met. It explicitly affirms unlimited permission to run the unmodified Program.

Output from running a covered work (the Program or a work based on it) falls under the license only if that output, given its content, itself constitutes a covered work. The test for her films is therefore their content. Section 2 also acknowledges fair use rights, or their equivalent, as provided by copyright law.